**Q: I figured I could skip pre-checks on a new server cert for our Claude Enterprise MCP tunnel. If it's bad, the proxy will complain, won't it?**

It won't complain about trust. The proxy in an MCP tunnel install can't detect a server certificate that the tunnel doesn't trust. The tunnel stack goes on looking healthy while each request fails, so a clean status tells you nothing about whether the certificate is accepted.

For that reason, check every server certificate that you issue before you deploy it. First have an Owner confirm that the issuing certificate authority (CA) is active on the tunnel. Then use OpenSSL 3 to check three things: that the certificate verifies against your CA, that it lists your hostnames, and that it matches its key.